Changing a version number is only the first part of this upgrade. Once requests use the new version, the developer goes through the list of breaking changes, fixes each one that applies to the integration, and adapts the code to the upgraded SDK or CLI. Testing against the new version comes last, ahead of the release, and that release carries both the version switch and the fixes. This sequence of switching, updating and testing is the upgrade path from Claude API version `2023-06-01` to `2026-10-21`.